Customers of a small internet provider chat with an automated assistant inside the company's Android app, and the app's only developer, Amara, wants her native code to hear about it when a conversation is handed off to support. The Zoom plugin in Anthropic's knowledge-work-plugins repository shows a relay for this in its Android virtual-agent example. The Kotlin function `injectHandoffFunction()` uses `webView.loadUrl(js)` to inject a listener for the `support_handoff` window event.

```kotlin
private fun injectHandoffFunction() {
    val js = """
        javascript: window.addEventListener('support_handoff', (e) => {
            AndroidHandoff.handleHandoff(JSON.stringify(e.detail));
        });
    """.trimIndent()
    webView.loadUrl(js)
}
```

When the event fires in the web page, the listener calls `AndroidHandoff.handleHandoff(JSON.stringify(e.detail))`. What crosses to Android is the event's `detail` property, serialized as a JSON string, and not the whole event object.